Three local authority nightlife strategy documents directly cited it, and parliamentary discussions on cultural spaces referenced it, a degree of governmental engagement that was new to its authors. According to Anthropic's customer case study, this policy influence belongs to the Claude-assisted edition of "State of Electronic Music," the annual report that Audience Strategies produces with the Night Time Industries Association.